Finance wants to know what each answer from a home-energy advice bot costs, and the engineer tracks spend, token counts and response times in a spreadsheet next to her Claude API eval. She assumes that showing them in the report will take extra configuration.

A hillclimb report covers these by default. The `perf_fields` entry of a hillclimb/v2 `state.json` lists which runtime fields to surface, and it is optional. When it is absent, the renderer that produces `report.html` falls back to six fields:

- `cost_usd`
- `in_tokens`
- `out_tokens`
- `web_searches`
- `tool_calls`
- `latency_s`

Cost, input and output tokens, and latency are all in that set, along with counts of web searches and tool calls. She needs `perf_fields` only if she wants a different selection, label or unit.